Handwritten Kubernetes manifests are piling up in the repository of an e-sports replay analyzer. Their author wants each Claude agent run to get a fresh place to execute commands and has been assembling the setup piece by piece.

Claude Managed Agents offers self-hosted sandboxes (beta, header `managed-agents-2026-04-01`), which run the agent's tool calls on your own infrastructure while Claude runs on Anthropic's side. On Kubernetes, use the Helm chart. It is also one of three ways to run one sandbox per session, which is the isolation that the replay analyzer is after:

- the Helm chart on Kubernetes
- a spawn script
- the SDK poller

Because this team already has a cluster, the Helm chart replaces the homemade manifests. The spawn script and the SDK poller are the other routes to launching a sandbox per session.